`client.beta.organization.apps.project_tag_keys.list()` is the Python SDK method that lists a Claude Enterprise organization's project tag keys, the categories such as `cost_code` used to label claude.ai projects. The feature is in beta. The client below reads the Enterprise Admin API key from the `ANTHROPIC_API_KEY` environment variable, and the loop prints each key's name and ID.

```python
client = anthropic.Anthropic()

for tag_key in client.beta.organization.apps.project_tag_keys.list():
    print(f"{tag_key.key}: {tag_key.id}")
```